When an Etsy seller asks whether a listing sits in the right category, or asks about attributes and item details, one skill in the Claude marketplace plugin SEO Optimize Listing for Etsy is meant to respond. It checks the category and fills in attributes such as colour, occasion or size. That skill is named category-and-attributes.